# How to approve a member's spend limit increase request with the Claude API

A spend limit increase request is a member's request for a higher cap on their spending in an organization. The Approve Spend Limit Increase Request endpoint, part of the Claude API's beta organization endpoints, grants a request that is still pending.

**1. Put the request's ID in the path.** The route is `POST /v1/organizations/spend_limit_increase_requests/{spend_limit_increase_request_id}/approve`.

**2. Choose the new limit.** Send `amount` as a string holding a non-negative integer in minor units of the currency. For USD the minor unit is the cent, so $500.00 is written `"50000"`.

**3. Decide whether to name a period.** The optional `period` parameter takes `"daily"`, `"weekly"` or `"monthly"`. If you omit it, the API uses the period the member was blocked on.

**4. Decide about the email.** Anthropic emails the requester about the approval unless the optional boolean `suppress_notification` is set.

**5. Send the call.** This example grants a monthly limit of $500.00 in a USD organization:

```bash
curl https://api.anthropic.com/v1/organizations/spend_limit_increase_requests/$SPEND_LIMIT_INCREASE_REQUEST_ID/approve \
    -H 'Content-Type: application/json' \
    -H 'anthropic-version: 2026-10-21' \
    -H "Authorization: Bearer $ANTHROPIC_API_KEY" \
    -d '{
          "amount": "50000",
          "period": "monthly"
        }'
```

The call does two things. It writes a per-user spend limit at `amount` for the member who submitted the request, and it moves the request to the `approved` status. Because the body above has no `suppress_notification`, the member also receives an email from Anthropic.